A dependency scanner inside a code-review agent prints "0 issues found" in its first log lines, long before it has read every package. The developer forwards those lines in the immediate reply, and the agent on `claude-opus-5-6` tells the user that the scan came back clean.

The agent uses async tools on the Claude Messages API, where the first `tool_result` has `status: "running"` and more results follow for the same call. That first running result should be short, because content that reads like a final outcome can lead Claude to treat the call as finished. The scan's output belongs in late results, the later `tool_result` blocks with the same `tool_use_id`. Text from sources outside the developer's control, such as third-party package descriptions, also stays out of the first result.

```json
{ "type": "tool_result", "tool_use_id": "toolu_01", "status": "running", "content": "The scan is still running. Job ID: scan-92." }
```